**`environment_id` and `work_id` in Stop Work**

`environment_id` and `work_id` are the two path parameters of the Claude API's beta Stop Work endpoint, and both are strings. The first identifies the self-hosted environment. The second identifies the work item, the unit of work that should be stopped. They appear in the URL in that order, with the environment first:

```
POST /v1/environments/{environment_id}/work/{work_id}/stop
```